**Runbook: collecting a finished Claude message batch (Java SDK)**

**Scope.** This procedure applies after a batch of Messages API requests, submitted through the asynchronous Message Batches API, has ended. You need an initialized Java SDK `client` and the `MessageBatch` object, here called `batch`.

**Step 1: check the date.** Results can be fetched for 29 days after the batch was created. Run the collection inside that window, and save anything that you want to keep for longer.

**Step 2: open the result stream.** `client.messages().batches().resultsStreaming(batch.id())` yields a `StreamResponse` of `MessageBatchIndividualResponse` items, one per result. Declare it in a try-with-resources header.

**Step 3: sort every item by outcome.** An item has a `customId()`, the label given to its request, and a `result()` that is succeeded, errored, canceled or expired.

```java
import com.anthropic.core.http.StreamResponse;
import com.anthropic.models.messages.batches.MessageBatchIndividualResponse;
import java.util.ArrayList;
import java.util.List;

List<String> resubmit = new ArrayList<>();

try (StreamResponse<MessageBatchIndividualResponse> results =
        client.messages().batches().resultsStreaming(batch.id())) {
    results.stream().forEach(response -> {
        String id = response.customId();
        response.result().succeeded().ifPresent(ok ->
            ok.message().content().forEach(block ->
                block.text().ifPresent(text -> System.out.println(id + ": " + text.text()))));
        response.result().errored().ifPresent(failed ->
            System.out.println(id + " error: " + failed.error().error()));
        response.result().canceled().ifPresent(canceled ->
            System.out.println(id + " was canceled"));
        response.result().expired().ifPresent(expired -> resubmit.add(id));
    });
}
```

**Step 4: act on what you found.** A successful item holds a message whose content is a series of blocks, and the code prints `text.text()` for each block in which `text()` is present. For an errored item, read what `failed.error().error()` printed before deciding on a fix. The IDs gathered in `resubmit` belong to expired requests, which have to be submitted again. Results come in any order, so look up the original requests by ID and never by where they appeared in the stream.